**How Claude matches Ping Identity logins to seats**

Two separate flows connect Ping Identity to Claude. SCIM provisioning pushes user records to Claude and assigns seats. Single sign-on (SSO), over SAML or OIDC, asserts who a person is at login. Claude joins the two by email address, its primary identifier, and the SCIM-provisioned email must be an exact string match for the SSO-asserted email. When the two flows read from different user attributes, the values can differ, and the person is blocked from their seat.

The problem arises on Claude Enterprise plans and in Console organizations that use SCIM provisioning. Team plans have no SCIM provisioning, so the scenario does not apply to them.

Ping Identity's two products, PingOne and PingFederate, both allow layered attribute mapping, and the choice of source attribute decides whether the match succeeds:

- In PingOne, the `email` attribute (Email Address) is recommended for both SCIM and SAML/OIDC. The `username` attribute is the default login identifier, and it may differ from email. It can be a value such as `testuser1`.
- In PingFederate with an LDAP directory, `mail` is the attribute to use. `sAMAccountName` and `uid` are sometimes mapped to email by mistake, and they may hold an employee ID or a short username.

PingFederate adds depth to the problem through its attribute contract system. The email value can travel from the LDAP source to the IdP adapter, then to the adapter contract, the SP connector and finally the assertion. A wrong mapping at any one of those layers delivers the wrong value to Claude, so an administrator has to trace the attribute end-to-end instead of inspecting a single screen.